To get a reply from `claude-sonnet-5-6` through Microsoft Azure AI Foundry in TypeScript, send a user message and read the `content` property of the result. How the client authenticated, by API key or by Azure AD, does not change this request. On an `AnthropicFoundry` client from `@anthropic-ai/foundry-sdk`, the method to await is `messages.create`.

```ts
import { AnthropicFoundry } from '@anthropic-ai/foundry-sdk';

const client = new AnthropicFoundry({
  apiKey: process.env.ANTHROPIC_FOUNDRY_API_KEY,
  resource: 'example-resource',
});

const message = await client.messages.create({
  model: 'claude-sonnet-5-6',
  max_tokens: 1024,
  messages: [{ role: 'user', content: 'Hello, Claude!' }],
});

console.log(message.content);
```